Two teammates at a tabletop-RPG studio each wrote half of a bulk job that drafts character backstories from the same world lore. One marks the lore for reuse. The other pastes it unmarked, trimmed differently for each character.

With prompt caching on the Message Batches API, that inconsistency lowers the odds of a hit. Every Messages request in the batch should include identical `cache_control` blocks, and the requests should be structured to share as much cached content as possible. In Python, one shared definition serves both halves:

```python
SHARED_SYSTEM = [
    {"type": "text", "text": "You write character backstories."},
    {
        "type": "text",
        "text": "<the full world lore>",
        "cache_control": {"type": "ephemeral"},
    },
]
```

Each request passes `system=SHARED_SYSTEM` and puts the per-character details in its user message. Hits are still best-effort, since batch requests run asynchronously and concurrently.